A backend engineer at a freight company wants every pull request checked for security flaws, but her team reaches Claude models through its AWS account and has no Claude API key to store.

The Claude Security plugin's GitHub Action, which scans code for vulnerabilities, can send its model requests to Amazon Bedrock instead. She adds `id-token: write` to the workflow's `permissions`. A step before the scan signs in to AWS by assuming the IAM role saved in `AWS_ROLE_TO_ASSUME`. The action gets `use_bedrock: "true"` in place of `anthropic_api_key`, along with the Bedrock names of Claude Sonnet 5 and Claude Opus 4.8. Its other inputs stay as they were.

```yaml
      - uses: aws-actions/configure-aws-credentials@v4
        if: github.event.pull_request.head.repo.full_name == github.repository || !github.event.pull_request
        with:
          role-to-assume: ${{ vars.AWS_ROLE_TO_ASSUME }}
          aws-region: us-west-2
          role-duration-seconds: 14400

      - id: claude-security
        uses: anthropics/claude-plugins-official/plugins/claude-security
        with:
          use_bedrock: "true"
          default_sonnet_model: us.anthropic.claude-sonnet-5
          default_opus_model: us.anthropic.claude-opus-4-8
```